To learn whether an AWS account qualifies for a Claude model that isn't marked open, a developer looks at the Amazon Bedrock model access page of the AWS console, since Amazon Bedrock defines criteria model by model. On the `bedrock-mantle` endpoint, which hosts the Messages API, this check applies to `anthropic.claude-haiku-5-5` (Claude Haiku 5.5), `anthropic.claude-sonnet-5-5` (Claude Sonnet 5.5), `anthropic.claude-opus-5` (Claude Opus 5) and `anthropic.claude-opus-5-5` (Claude Opus 5.5).